A ferry operator's schedule importer sometimes waits indefinitely on a slow download that Claude requested. The Python function that reads shell output blocks and takes no time limit.

With the Claude API's bash tool (`bash_20250124`), the application owns the shell and the timeout. This helper runs the blocking call in a single worker thread and waits with a deadline:

```python
import concurrent.futures
import os
import signal


def execute_with_timeout(session, command, timeout=30):
    with concurrent.futures.ThreadPoolExecutor(max_workers=1) as pool:
        future = pool.submit(session.execute_command, command)
        try:
            return future.result(timeout=timeout)
        except concurrent.futures.TimeoutError:
            os.killpg(session.process.pid, signal.SIGKILL)
            session.restart()
            return f"Error: command did not finish within {timeout} seconds"
```

`session` is the persistent bash session, whose shell was started in its own process group. A command that finishes in time returns its output. On `concurrent.futures.TimeoutError`, the helper kills the group (the shell and everything the command started), restarts the session, and returns the error string, which goes back to Claude as an error `tool_result`.